**How to add a `state` check to a Zoom OAuth flow in Node.js**

These steps follow the example in the Zoom plugin for Claude (anthropics/knowledge-work-plugins), where the OAuth `state` value guards against Cross-Site Request Forgery (CSRF).

**1. Create the state and redirect.** In the `/auth` route, generate the value from a cryptographically secure random source and keep it server-side in the session. Then build the authorization URL from `https://zoom.us/oauth/authorize` with four query parameters: `response_type`, `client_id`, `redirect_uri` and `state`.

```javascript
const crypto = require('crypto');

app.get('/auth', (req, res) => {
  const state = crypto.randomBytes(16).toString('hex');
  req.session.oauthState = state;

  const authURL = new URL('https://zoom.us/oauth/authorize');
  authURL.searchParams.set('response_type', 'code');
  authURL.searchParams.set('client_id', process.env.ZOOM_CLIENT_ID);
  authURL.searchParams.set('redirect_uri', process.env.ZOOM_REDIRECT_URL);
  authURL.searchParams.set('state', state);

  res.redirect(authURL.toString());
});
```

The client ID and the redirect URI come from the environment variables `ZOOM_CLIENT_ID` and `ZOOM_REDIRECT_URL`.

**2. Compare the state in the callback.** The `/callback` route takes `code` and `state` from `req.query` and compares the state with `req.session.oauthState`. A mismatch ends the request with HTTP 403.

```javascript
app.get('/callback', async (req, res) => {
  const { code, state } = req.query;
  const sessionState = req.session.oauthState;

  if (state !== sessionState) {
    return res.status(403).send('Invalid state parameter - possible CSRF attack');
  }

  delete req.session.oauthState;

  const tokens = await exchangeCodeForToken(code);
  // ...
});
```

**3. Discard the state, then exchange the code.** The Zoom plugin treats the state as one-time use, so `delete req.session.oauthState` runs right after verification and before the token exchange. The call to `exchangeCodeForToken(code)` is reached only when the two values matched.